**Q: I'm fairly new to Google Cloud IAM. Someone on my team has `roles/claude.admin`. Does that cover Safety Cases, and should I just give it to all our reviewers?**

It covers them. On Claude Models on Google Cloud (Anthropic managed), a caller of the beta Safety Cases API needs the IAM permissions for Safety Cases, and `roles/claude.admin` includes those permissions. The Compliance API has to be turned on too.

Don't hand it out widely, though. The Safety Case permissions cover every workspace, so anyone who has them isn't restricted to a single workspace's cases. Limit who gets them. To confirm that a caller is set up, list Safety Cases and look for a 200 response.